Playbook, escalation chain, risk calibration and house style are the four things that a lawyer's Claude plugin gathers at the outset. It collects them from the user through a short setup interview. According to Anthropic's Claude changelog, this interview is how each of Claude's 12 legal practice-area plugins begins; those plugins package the tasks lawyers run most, one per legal role.